A sports analytics company runs an agent that crunches match statistics and draws charts. As its first step, the agent installs the data libraries that it needs. The developer wants to tighten the sandbox's network access and wonders how to do so while keeping those installs working.

Claude Managed Agents has a dedicated setting for this case. The sandbox is described by an environment config, and its networking can be set to `limited`, the preferred choice, under which the developer allows only what the job needs. When the agent installs packages, the environment's `limited` networking should include:

```yaml
allow_package_managers: true
```

The setting is tied to the job: it belongs there because this agent installs packages. An agent that installs nothing has no reason to include it. The analytics developer therefore keeps `limited` and adds this one line, with no need to move to `unrestricted`.